Consider two custom tools in one application built on the Claude Messages API: a lookup that returns in a few seconds and a job on another system that runs for minutes. The lookup should get an ordinary tool result, since postponing its answer would usually add another request and another response. The long job suits a different treatment, in which the application marks the call as running and reports the outcome when it arrives. That treatment is the async tools feature, which is intended for minutes-long work such as builds and test runs.